A clerk at an orthopedic urgent care sees injury codes that end in a letter and have an X in the middle. He asks whether those characters, or the dot, ought to be tidied up when a code is copied from a lookup.

The lookup step of the `icd10-cm-skill`, in Anthropic's Claude for Healthcare plugin (`anthropics/healthcare` repository), tells Claude to leave them alone. The plugin's ICD-10 Codes connector, which supplies the skill's lookup tools, returns complete ICD-10-CM codes, including 7th characters (A/D/S) and X placeholders for injury codes.

Claude's instruction is to copy each code exactly as the connector returns it. If the returned code includes a dot, the dot is kept; if it has none, none is added. In the skill's words: "Do not reformat, strip, or extend what the connector gave you."